An agent at an insurance broker re-scores risks and flags worrying vendor terms overnight. The chief operating officer asks who is supposed to act on this output, and whether the agent's score counts as a decision.

Anthropic Deputy CISO Jason Clinton's guide to agentic AI says that human accountability is part of the workflow, because deliberately accepting risk is an act performed by humans with the authority to accept it. The output needs somewhere to land. With ISO 42001 or something like it, backed by a live risk register and an executive risk council, re-scores reach the people who can accept them and flagged vendor terms reach the people who negotiate them. Clinton adds that for an organization that already has ISO 27001, adding 42001 is often an incremental addition with the current auditor.